Some work can only be done by looking at a screen, clicking on it and entering text. When an application needs Claude to handle such work autonomously in a desktop environment, Claude must be able to see the display and act on it through pointer and keys. Screenshot capture provides the view, while mouse and keyboard control provides the means to act. On Claude Platform, the feature that bundles these capabilities is called the computer use tool.